Pressing `f` to filter by status was introduced in Claude Code release 2.1.186 on June 22, 2026, and it works in the agent detail view of the `/workflows` command. Users looking for skills among their installed plugins got a dedicated place in that release too: a "Skills" section, found on the Installed tab of `/plugin`.